Among the options of `clear_tool_uses_20250919`, four shape when and how tool results are removed. `trigger` is the threshold that starts clearing once exceeded. `keep` is the number of tool uses left after clearing. `clear_at_least`, which is optional, is the minimum number of tokens to clear. `exclude_tools` lists tools excluded from clearing. The strategy is tool result clearing, from the Claude API's context editing beta (header `context-management-2025-06-27`).

```python
{
    "type": "clear_tool_uses_20250919",
    "trigger": {"type": "input_tokens", "value": 30000},
    "keep": {"type": "tool_uses", "value": 3},
    "clear_at_least": {"type": "input_tokens", "value": 5000},
    "exclude_tools": ["web_search"],
}
```